A nurse who does most of her household shopping online wants Claude to point her to stores that pay something back on a purchase, and to tell her how much each one pays. She has no interest in opening a dozen store sites to check.

The Claude marketplace on claude.com lists a plugin called Paybooc that fits this. Its listing describes what it offers in one line: "Paybooc Shopping Rewards links and reward rates for partner online stores". The plugin supplies the links to those partner stores and the reward rate that each store carries.

To get it, she opens the Paybooc page in the marketplace and selects "Add to Claude". Only partner online stores are covered, and the listing says that eligibility and payout follow partner terms.